# Worked example: budgeting seats on the Claude Team plan for scientists

A verified university lab is choosing between two seat mixes on the Claude Team plan for scientists, the discounted Claude Team plan for academic and non-profit research groups. Three rules drive the arithmetic.

- **Price.** Standard seats are $0 per user per month. Premium seats are $15 per user per month, or $180 per user per year when billed annually.
- **Usage.** Premium seats add five times more usage and higher limits for long-running analyses.
- **API credits.** Claude Max, Ultra, and Team plans include monthly credits for the Claude API. On this plan, a Standard seat brings $20 USD and a Premium seat brings $100 USD. The credits of all seats are pooled into one monthly balance, which is capped at $500.

**Mix A: 6 Standard seats and 2 Premium seats.** The seats cost 2 × $15 = $30 per month, or 2 × $180 = $360 per year with annual billing. The credits add up to 6 × $20 + 2 × $100 = $320, below the cap, so the monthly balance is $320.

**Mix B: 10 Standard seats and 4 Premium seats.** The seats cost 4 × $15 = $60 per month, or $720 per year with annual billing. The credits add up to $200 + $400 = $600, above the cap, so the monthly balance is $500. A fifth Premium seat would bring its extra usage but would not raise the balance.

These seat prices cover the 12 months from sign-up. After that, seats renew at the then-current price for this plan, so the lab cannot assume the same figures for its second year. Anthropic notifies workspace admins before the renewal happens.